**How long to stay threadless after compacting mid-call**

The async tool call finishing isn't enough by itself to return to message threads (beta) on the Claude Messages API. A conversation using the `compact_20260112` edit that gave up `thread` over a call running at compaction goes on without that field for a while longer. The return point comes when compaction happens again, yields a summary, and finds no call running. The new thread then begins with nothing but that later `compaction` block.